A data engineer, Olu, kicked off a schema migration with Claude Code at claude.ai/code. Twenty minutes in, the task has moved from reading code to rewriting files, and he wants to change how freely Claude acts. His first thought is to abandon the run and start over with a different setting.

There's no need to restart. The setting is the session's permission mode, which governs what Claude does without asking first, and a Claude Code cloud session lets him choose it from the mode dropdown at two points: when he creates the session and at any time while it runs. Olu opens the dropdown in the running session and picks another mode. This way of choosing the mode holds for cloud sessions outside Projects, the feature in which Claude starts and tracks many cloud sessions for one body of work.